`--max-turns` is a flag that you add to the `claude_args` input of the `anthropics/claude-code-action` step in a Claude Code GitHub Actions workflow. It bounds how long a run lasts and how much it costs. The flag works with every supported cloud provider: Amazon Bedrock, Google Cloud's Agent Platform, and Microsoft Foundry. It belongs in the same `claude_args` string that selects the model, such as the one in this Amazon Bedrock step:

```yaml
- uses: anthropics/claude-code-action@v1
  with:
    github_token: ${{ steps.app-token.outputs.token }}
    use_bedrock: "true"
    claude_args: '--model us.anthropic.claude-sonnet-4-6'
```